**Four kinds of item with an `upsert_` tool**

Segments, calculated metrics, audiences and projects are the four kinds of item that have a tool carrying the prefix `upsert_`. In the same order, the tools are `upsert_Segment`, `upsert_CalculatedMetric`, `upsert_Audience` and `upsert_Project`. They are part of the Adobe Customer Journey Analytics plugin for Claude, whose marketplace listing also says users can create and manage segments and calculated metrics.